An audiobook studio uses claude-opus-5-5 on the Claude API to write long narration scripts. Its developer wants a second model to finish any script that gets refused midway, and the studio's purchasing manager asks which terms would apply.

Resumable Messages is the feature for this. A request turns it on with this beta header:

```text
resumption-2026-10-08
```

With the feature enabled, another model might be able to take over a refused turn. After a fallback, the header stays on later requests too.

For the purchasing manager, the answer is that Resumable Messages is in beta. Anthropic provides it under the customer's agreement with Anthropic, such as the Commercial Terms of Service, and under the Beta Services section of the Service Specific Terms.